**Scopes for an MCP server**

A scope is a named permission that a client requests and an access token carries. When setting up an authorization server for a Model Context Protocol (MCP) server, define a scope such as `mcp:tools` and make it available to the clients that will connect. Some products add a prefix to scope names; if yours does, use the full name everywhere that `mcp:tools` would appear. With more than one scope defined, list only those needed for basic use in `scopes_supported`.